# Wrapper classes or nested hashes: where the schema goes in PHP and Ruby

On the wire, a structured-outputs request to the Claude API places its JSON schema in `output_config.format`, and Claude's response follows that schema. When the schema is raw, meaning plain JSON from a file, an OpenAPI spec or runtime code, each SDK expresses the nesting in its own idiom.

The Claude Ruby SDK mirrors the JSON closely. Keys such as `max_tokens` and `output_config` keep their snake_case spelling, `format` is a hash stating `type: "json_schema"`, and the schema is another hash. The client comes from `Anthropic::Client.new`, and a constant can name the model.

```ruby
client = Anthropic::Client.new
response = client.messages.create(
  model: Anthropic::Model::CLAUDE_OPUS_5_6,
  max_tokens: 1024,
  messages: [{ role: "user", content: "Name the city: we landed in Lisbon at noon." }],
  output_config: {
    format: {
      type: "json_schema",
      schema: {
        type: "object",
        properties: { city: { type: "string" } },
        required: ["city"],
        additionalProperties: false
      }
    }
  }
)
```

The Claude PHP SDK uses two classes from the `Anthropic\Messages` namespace for the outer layers. `JSONOutputFormat::with()` receives the schema as an associative array, and `OutputConfig::with()` receives that format. The named arguments of `messages->create()` are camelCase (`maxTokens:`, `outputConfig:`), and a string such as `'claude-opus-5-6'` can select the model.

```php
use Anthropic\Messages\OutputConfig;
use Anthropic\Messages\JSONOutputFormat;

$client = new Client();
$message = $client->messages->create(
    maxTokens: 1024,
    messages: [['role' => 'user', 'content' => 'Name the city: we landed in Lisbon at noon.']],
    model: 'claude-opus-5-6',
    outputConfig: OutputConfig::with(format: JSONOutputFormat::with(schema: [
        'type' => 'object',
        'properties' => ['city' => ['type' => 'string']],
        'required' => ['city'],
        'additionalProperties' => false,
    ])),
);
```

Inside the schema, the two languages agree: keywords keep their JSON Schema spelling, `additionalProperties` is `false` on every object, and unsupported features return a 400 error.